Thinking blocks are the parts of a Claude API reply that hold Claude's thinking before the answer. With Claude Opus 5.6, these blocks look empty by default. They aren't actually without content: each still contains the full thinking, in encrypted form. An app should save them in the conversation history exactly as Claude sent them, despite their empty appearance.